Display & Video 360 by Markifact is a plugin listed in the Claude marketplace on claude.com. It lets a user create, manage and report on Display & Video 360, abbreviated DV360, from within Claude. The listing opens with the line "Create, manage and report on DV360 in Claude." and names Markifact's Display & Video 360 MCP as the component that carries out the work.